The developer of an inventory assistant wrote a loop that checks whether Claude asked for a tool, calls the matching function, appends the result and sends another request. Timing code is also pasted around every API call in the project.

The tool runner, an SDK helper on Claude Platform, replaces the loop. It runs the developer's tools when Claude calls them and sends the results back, so the stock-lookup function is supplied once and the helper manages the exchange.

SDK middleware replaces the pasted timing code. It is a hook in the Anthropic SDKs that runs the developer's code before each request is sent and after its response is received. Starting a timer in the first position and recording it in the second gathers that logic in one place.